**Since Managed Agents updates keep whatever I omit, that goes for keys inside `model` too, right?**

No. Preservation applies to top-level fields you leave out. Once an update in Claude Managed Agents (beta) includes `model`, the new object replaces the stored one as a whole, and omitted keys are lost. Take an agent stored with `claude-opus-5-6`, `"effort": "high"` and `"inference_geo": "us"`, then run this Python call:

```python
client.beta.agents.update(
    agent.id,
    model={"id": "claude-opus-5-6", "speed": "standard"},
)
```

The US inference geo pin is removed, because `inference_geo` is missing. The single exception is `effort`: the `id` didn't change, so the level stays `high`. Had the update changed the `id` and omitted `effort`, the level would reset to the new model's default.